**Spot the faults: a draft key specification for Claude CMEK**

A colleague has drafted this plan for a Google Cloud KMS key that Claude will use as a customer-managed encryption key (CMEK). Three of its five lines are wrong.

1. Make a symmetric encrypt/decrypt key.
2. Use HSM protection.
3. Build the label from the organization ID in uppercase, keeping the `org_` prefix.
4. Grant access to the service account address someone pasted into team chat.
5. Give that account the encrypt/decrypt role only.

**Lines 1 and 2 are sound.** In gcloud they are `--purpose=encryption` and `--protection-level=hsm`. In the Google Cloud console they are Purpose Symmetric encrypt/decrypt, Algorithm Google symmetric key, Key material Generated key, and Protection level HSM. Dropping the HSM flag yields software protection, but HSM is what Anthropic strongly recommends.

**Line 3 is wrong twice.** The label key is `anthropic-org-<ORGANIZATION_UUID>`, using the bare UUID in lowercase, and the value is `true`. The ID is found on the Organization page in Claude Console settings or under **Organization settings**, **Organization and access** in claude.ai.

**Line 4 is unsafe.** An address that arrives by chat or email must never be used. The single valid principal is `anthropic-cmek-client-us@gcp-anthropic-cmek-clients.iam.gserviceaccount.com`, which gcloud expects with a `serviceAccount:` prefix.

**Line 5 is incomplete.** The account needs `roles/cloudkms.viewer` in addition to `roles/cloudkms.cryptoKeyEncrypterDecrypter`, with one binding command per role. The missing one is:

```bash
gcloud kms keys add-iam-policy-binding <your-key-name> \
  --project=<your-project-id> \
  --location=<region> \
  --keyring=<your-keyring-name> \
  --member="serviceAccount:anthropic-cmek-client-us@gcp-anthropic-cmek-clients.iam.gserviceaccount.com" \
  --role=roles/cloudkms.viewer
```

Anyone granting through the console should confirm that **Resource** shows the key, not the key ring or project.